**Choosing a Mailtrap Tool by Task**

The Mailtrap plugin for Claude is a Model Context Protocol (MCP) server. With it, an AI assistant can send email through Mailtrap's delivery API, test email in Mailtrap's sandbox environment, and create, update, delete or list email templates. The questions below lead from a task to the tool whose name fits it.

**Is the task to send an email?** The tool for sending is `send-email`.

**Does the task involve a template?** A new template calls for `create-template`, and a change to an existing one calls for `update-template`. To see which templates exist, the tool is `list-templates`, and removing one takes `delete-template`.

**Is the task about organizing the testing environment?** The sandbox, Mailtrap's email testing environment, has tools for projects and tools for inboxes. Projects are covered by `list-sandbox-projects`, `create-sandbox-project` and `delete-sandbox-project`. Inboxes have five tools: `create-sandbox-inbox`, `get-sandbox-inbox`, `update-sandbox-inbox`, `delete-sandbox-inbox` and `clean-sandbox-inbox`. Cleaning an inbox and deleting an inbox are separate tools, so a request should state which one is wanted.

**Is the task to review sending activity?** Sending statistics come from `get-sending-stats`. Email logs are listed with `list-email-logs`, and `get-email-log-message` gets a message from the logs.

A request that spans several of these questions maps to several tools. Revising a template, sending an email and then checking the statistics, for instance, would involve `update-template`, `send-email` and `get-sending-stats`.